Giving Claude a task in voice mode, a beta feature that Anthropic announced on December 11, 2026, takes two steps. The user starts voice mode in a chat and then says what they need. The request can be to make or update a document, a presentation or a spreadsheet, and the user can carry on talking while Claude does the work.